**Q: If CLUE can investigate the same alert one way on Monday and another way on Tuesday, isn't that a defect Anthropic is trying to remove?**

Anthropic says the opposite. In its account, traditional security tooling treats inconsistency as a bug, while CLUE (Claude Looks Up Evidence) treats it as a feature. CLUE is the Claude-powered detection and response platform built by Anthropic's Detection Platform Engineering team. The term Anthropic uses is non-determinism: the same alert might get investigated differently on different days. Anthropic considers that fine because sometimes the second path finds something the first missed. The team was also experimenting with running multiple investigation strategies in parallel and comparing the results.